Three IDs travel with each model call that a self-hosted Claude Managed Agents server makes to the Claude API:

1. The ID of the session that the call belongs to.
2. The ID of that session's agent.
3. The ID of that session's environment.

They are sent in addition to the conversation so far, which includes tool inputs and tool results. The Claude API is the default inference provider for the server.